If an `extract` pattern for a masked environment variable finds no match, Claude Code's default is to hand the variable to sandboxed commands unmasked, the behavior named `"warn"`. Two stricter outcomes exist. Choosing `"deny"` drops the variable from the commands' starting environment, and choosing `"error"` halts sandbox setup until someone corrects the configuration. Neither stricter value is accepted on an entry that has `decode`. The choice is made with the `onExtractNoMatch` field in `sandbox.credentials.envVars`.